# Custody of a conversation in Claude Managed Agents

A session's history is called its transcript, and the party that runs Claude Managed Agents is the party that stores it. Three arrangements show the rule at work.

In the first, Anthropic runs the service. Anthropic stores transcripts until you delete them, and a legacy zero data retention (Legacy ZDR) arrangement does not cover them. The second arrangement, self-hosted sandboxes, moves only the sandboxes to your infrastructure. Anthropic still runs the rest, so transcript storage matches the first case: Anthropic holds the transcripts until you delete them, outside Legacy ZDR.

The third arrangement is self-hosted Claude Managed Agents, where you run the server, its database, and the sandboxes, and you store each transcript yourself. Age alone never removes one. A session, archived or not, stays in your database with its history until you delete it through the API. The server can refuse that request while the session is running, and it keeps the session's ID after a successful delete.

Storing the transcript yourself does not keep the conversation inside your network. Model calls carry it to the inference provider, the service that answers them, and that provider determines the terms and retention settings:

- **Claude API:** the data retention agreement and settings that your organization has with Anthropic.
- **Amazon Bedrock or Claude Models on Google Cloud (Google managed):** your agreement with that cloud provider, including its data retention terms.
- **Microsoft Foundry:** Anthropic's data use terms under both hosting options, plus Microsoft's terms for your use of Foundry.

One condition cuts across the whole list. Some models have a data retention requirement of their own, and it applies wherever those models are offered.